**Different settings for one team**

A manufacturing company has rolled out Claude Desktop 3P with one configuration. The engineering manager wants a few settings changed for her team only, and the administrator, Owen, wonders whether he needs to maintain a second full configuration.

He doesn't. The Enterprise Admin Console offers permission policies, which give one group settings that differ from the organization-wide ones. The steps are:

1. Save the **Connection** page first.
2. Go to **Organization settings > People > Permission policies**.
3. Click **Add permission policy** and pick a group.
4. Set only the settings that should differ.

Each group can have one policy, and that includes groups synced from the identity provider, so Owen can pick the synced engineering group directly. A policy can change most settings, with limits. For example, it can narrow the organization-wide list of managed MCP servers but can't add to it.